The Claude Cookbook notebook "Tool choice", published May 15, 2024, described three options for the `tool_choice` parameter, which controls how Claude calls the tools in a request. The `auto` option lets Claude decide whether to call any of the provided tools. The `tool` option forces Claude to always use one particular tool. The `any` option requires Claude to use one of the provided tools without fixing which one. The two forced options, `tool` and `any`, are accepted on Claude Haiku 5.5, while Claude Opus 5.5, Claude Sonnet 5.5 and Claude Fable 5.1 reject them with a 400 error.